**Q: What number should count as "equal quality" when I migrate to a cheaper Claude setup? The old model's average eval score seems natural.**

Choose that bar, the quality floor, before round 1 of the search, and write down your rationale. The baseline's best repeat is one example of a suitable floor. Never use the baseline mean read after the fact.

The average is weaker than it looks. In one measured migration, the registered floor was deliberately set above the baseline mean, because a single-repeat score at or just under that mean is as likely to be below baseline as at it. A read like that is not admissible evidence of parity with the old configuration.